**`library_submission_id` as the link between submission and decision**

`library_submission_id` connects two activity types in the Compliance API feed, `GET /v1/compliance/activities`. It appears on `org_library_submission_created`, written when a member submits a skill or plugin to the organization library. Any decision on that submission is then recorded as `org_library_submission_resolved` with the same `library_submission_id`, and that record also shows whether a reviewer made the decision. The field is a plain string on the created record and an optional, nullable string on the resolved one.